A rule or directory path that a permission update adds partway through a Claude Code session may contain text that wouldn't survive as the same value on the command line of a restarted process. Since a `/tui` renderer switch depends on that restart, Claude Code declines it. The parentheses in `Cannot switch renderers in this session` then read `permission rules a command line cannot carry intact` for a rule, or `added directories a command line cannot carry intact` for a path.